**Renewing the `credential_source` token for a Claude apps gateway upstream**

More than five minutes before expiry is the deadline for a process that writes a token file for Claude apps gateway to put a fresh token in place. This applies to an upstream with a Google credentials file of type `external_account`, where `credential_source` points to that token. Without renewal in time, requests work only until Google's access token runs out and then begin failing. The sign to watch for in the gateway log is a warning containing `upstream <name>: Google issued an access token that expires in <N>s`.